**A Claude Tag Bundle secret cannot be read back**

No response from the beta Claude Tag API gives back a secret that was saved in a Bundle credential. Listing a Bundle's credentials (List Bundle Credentials, newest first by `created_at`) shows none, and fetching one by `credential_id` (Get Bundle Credential) shows none either. A successful save also says nothing about whether the secret works, since it is not tried against the service. The endpoint that accepts the secret in this way is Create Bundle Credential:

```
POST /v1/organizations/claude_tag/bundles/{bundle_id}/credentials
```